A used-car marketplace shortens seller descriptions with Claude Haiku 4.5. Moving the job to Amazon Bedrock's `bedrock-runtime` endpoint, its developer puts `anthropic.` in front of the Claude API name `claude-haiku-4-5-20251001` and considers the conversion finished.

Two pieces are still missing. On `bedrock-runtime`, Claude models from before the 4.6 generation keep the snapshot date and also end in `-v1:0`:

```text
anthropic.claude-{name}-{major}-{minor}-{YYYYMMDD}-v1:0
```

For Claude Haiku 4.5, the pattern yields:

```text
anthropic.claude-haiku-4-5-20251001-v1:0
```

The second piece goes at the front. To call the model, the developer adds an inference profile prefix, such as `global.` or `us.`, to that ID. This dated format belongs to `bedrock-runtime`; Amazon Bedrock (`bedrock-mantle`) lists the same older models by an ID without the date.